**Decision guide: does a Claude Code plugin fit your situation?**

Anthropic says that plugins help standardize Claude Code environments around a set of shared best practices. A plugin packages any mix of slash commands (shortcuts for frequent operations), subagents (agents built for specialized development tasks), MCP servers (links to tools and data sources over the Model Context Protocol), and hooks (customizations of Claude Code's behavior at key workflow points). Anthropic lists five common use cases, which can be matched to a role.

*If you lead an engineering team and want consistency,* a plugin can enforce standards by ensuring that specific hooks run for code reviews or testing workflows.

*If you maintain an open source project,* you can support users by providing slash commands that help developers use your packages correctly.

*If you have built a workflow that boosts productivity,* such as a debugging setup, a deployment pipeline, or a testing harness, a plugin lets you share it easily with others.

*If your team needs to connect internal tools and data sources through MCP servers,* plugins with the same security and configuration protocols can speed up the process.

*If you are a framework author or technical lead,* you can package several customizations that work together for a specific use case.

The format's future is relevant to all five cases. In its October 9, 2025 announcement, Anthropic said that plugins would be its standard way of bundling and sharing Claude Code customizations from then on, and that the format would keep evolving as more extension points were added.